# How to build a calculator tool and run it automatically (Ruby SDK, beta)

The auto-looping tool runner in the Anthropic Ruby SDK executes tools and carries the conversation forward for you. It is a beta feature. These steps give it a calculator.

**1. Declare the arguments.** Each field of the `Anthropic::BaseModel` subclass is `required :name, Type` or `optional :name, Type`. Add `doc:` to any field that needs a description.

```ruby
class CalculatorInput < Anthropic::BaseModel
  required :lhs, Float, doc: "Left operand"
  required :rhs, Float, doc: "Right operand"
  required :operator, Anthropic::InputSchema::EnumOf[:+, :-, :*, :/]
end
```

**2. Write the tool.** Subclass `Anthropic::BaseTool`, describe the tool with `doc`, name the schema with `input_schema`, and put the logic in `call`. The `input_schema` line must be present.

```ruby
class Calculator < Anthropic::BaseTool
  doc "i am a calculator and i am good at math"
  input_schema CalculatorInput

  def parse(value) = value

  def call(expr)
    expr.lhs.public_send(expr.operator, expr.rhs)
  end
end
```

**3. Decide whether to pre-process.** Overriding `#parse` lets you work on the tool call arguments before `#call` runs. The override above returns its argument untouched. Replace its body if the arguments need adjusting.

**4. Start the runner.** Call `tool_runner` on `client.beta.messages`, where `client` is your SDK client, and pass an instance of the tool.

```ruby
tool = Calculator.new

client.beta.messages.tool_runner(
  model: "claude-sonnet-5-6",
  max_tokens: 1024,
  messages: [{role: "user", content: "What's 15 * 7?"}],
  tools: [tool]
).each_message { puts _1.content }
```

The block given to `each_message` prints the content of each message. Your code contains no check for a tool call and sends no tool result, since the runner handles the tool execution loop.